**Q: First-time founder here, and everything lands on my desk. How would Claude help me work out what to keep?**

Anthropic's Founder's Playbook suggests having Claude build a list of the things only you should be doing at the Scale stage. That list could include product narrative decisions, board relationships, enterprise deals and founder-to-founder conversations. Anything that isn't on it is a candidate for delegation or for automation with Claude Cowork. The guide notes that seeing clearly where to invest time and attention can be a challenge for first-time founders. More broadly, it says AI-native founders who reach Scale can use Claude, Claude Code and Claude Cowork to keep scaling the same way they built.